**Q: When does the "create a user profile" step of EFS onboarding differ from the standard call?**

Two cases alter it for Enterprise Frontier Safeguards (EFS, beta) on Claude Models on Google Cloud (Google managed). If the end customer already has a user profile, mark that profile as eligible and create nothing new. If they buy API access from your platform, create the profile with `access_type` set to `passthrough`. The field is `accessType` in Java and PHP, and `AccessType` in C# and Go. With the Python SDK:

```python
import anthropic

client = anthropic.Anthropic()

profile = client.beta.user_profiles.create(
    name="Example Co",
    access_type="passthrough",
    policy_attestations={
        "efs_edc_20261119": {
            "type": "list",
            "eligibility_list_id": "elst_011CZkZEw1jJdr7oATSiWoB2",
        },
    },
    workspace_id="wrkspc_01JwQvzr7rXLA5AGx3HKfFUJ",
    betas=["platform-efs-attestation-2026-11-05"],
)
```

Substitute your own eligibility list ID and default workspace ID.